**Q: We're nowhere near 60 changes, yet setting up a channel in Claude Tag was throttled. Is that a bug?**

Not necessarily. In the Claude Tag API (beta, for Claude Enterprise organizations), a request to set up a Slack channel can return `429` for two reasons: your organization's own API budget ran out, or Slack's own rate limits were reached. The second can happen while your change budget, with its burst of 60, still has room.

The handling is identical whichever limit caused it. Read the `retry-after` header, which holds a number of seconds, wait that long, and then send the same request again. That rule covers every `429` from the Claude Tag API, not only the ones on channel setup.